**Data retention requirement for Claude Fable 5.2**

*One workspace's Claude API calls to `claude-fable-5-2` fail, and a colleague mentioned retention settings. Could that be the cause?*

It could. Claude Fable 5.2 and Claude Mythos 5.2 are designated Covered Models, and both require 30-day data retention. On the Claude API, a request fails when it comes from an organization or a workspace that lacks 30-day retention, so look at that workspace's retention configuration.

This rule predates the 5.2 release: Claude Fable 5.1 and Claude Mythos 5.1 carry the same 30-day requirement. The failure behavior described here is for the Claude API. If you also use another platform, check the model-specific retention details for it.